The knowledge-wiki quickstart in anthropics/claude-quickstarts runs entirely on Managed Agents (beta). That platform provides the memory stores, agents, sessions and dynamic workflows, and it is enabled by default for API organizations. If `client.beta.agents.create` returns a permission error, the user should ask the organization's admin. The notebook needs Python 3.11 or later and the public `anthropic` Python SDK, version 2.0 or later, which sends the beta headers and is installed by `requirements.txt`.